`message_delta` in the Claude API's raw Server-Sent Events stream places its two pieces of information at different depths. `stop_reason` is nested inside the `delta` object, while `usage` sits at the top level of the JSON, next to `type` and `delta`:

```
event: message_delta
data: {"type":"message_delta","delta":{"stop_reason":"end_turn"},"usage":{"output_tokens":12}}
```

A raw HTTP client therefore reads `delta.stop_reason` (here `end_turn`) and `usage.output_tokens` (here 12).